**Who renews an expired MCP tunnel server certificate**

The fix for an expired server certificate on a Claude Enterprise MCP tunnel depends on where the certificate came from. A certificate you issued is yours to renew. An added Docker Compose host gets its certificate by copying from the first host, so no renewal runs there: the first host renews when needed, and the new certificate is copied over. The remaining case is a certificate issued by the tunnel's setup component, whose renewal steps run in a cluster or on the first host.